What do people type when a pipe bursts at midnight, and what would it cost to show up for those searches? Greg, a plumber in Chicago, wants both answers before he commits any money to ads.

The Adspirer plugin in the Claude marketplace has a `/keyword-research` command for this. The user follows the command with a plain description of the business, and Adspirer's own example matches Greg's trade:

```
/keyword-research emergency plumbing business in Chicago
```

The command returns keyword suggestions with three kinds of supporting information: search volume, CPC (cost per click) ranges and budget guidance. Greg can compare how often terms are searched with what clicks cost, and use the budget guidance when deciding how much to spend. Keyword research is one of the four areas covered by Adspirer's 91 tools.